Diego, a systems administrator, has to rebuild the compromised gateway machine for his team's Claude Code runners. Restoring last week's snapshot looks like the fastest route.

For an exposed self-hosted Agent Proxy, that shortcut is ruled out: he must not reuse the old proxy's files or backups. He sets up a new proxy on a new VM or pod with a new Agent Proxy key, new certificate authorities (CAs), and a new cloud identity if the proxy needs one.

His settings and request hook still carry over, but he applies them again from copies kept off the old machine, such as the ones in his team's configuration repository. New runners start last, and the old CAs must be removed from them. All of this follows cutting off the old proxy and rotating the credentials it could read.